Grace handles onboarding at a wealth firm. A family likes the firm but keeps delaying, because they have been with their current advisor for fifteen years and worry that moving the accounts will be messy.

The investment-proposal skill in anthropics/financial-services (meeting-prep-agent plugin) names this worry: "The transition plan matters — clients fear the disruption of switching advisors". Its final proposal section, "Getting Started", is one page. It covers the account opening process, the asset transfer timeline, a transition plan if the client is moving from another advisor, what to expect in the first 90 days, and the required documents and next steps. This family is leaving another advisor, so the transition plan applies to them. Grace can supply her firm's process and timeline for the page, and the family can then read how the move would unfold.